In most weeks an ad budget should stay where it is, and a campaign below the minimum volumes set in `diagnostics.md` should not be touched. A cut is warranted in two cases. One is a cost per result at least 40% worse than the trailing average; the other is a falling click-through rate (CTR) combined with a frequency above 4, frequency being how often each person sees the ad. These thresholds are set by the Change Playbook of the ad-manager skill in Anthropic's small-business plugin.